**Cloud environments in the Claude Desktop Code tab**

**Cloud** is a group of environments in the environment selector, the control in the Claude Desktop Code tab that chooses where Claude runs. Selecting one of them when you start a session creates a cloud session, which runs on Anthropic-managed infrastructure by default. The session continues even if you close the app or shut down your computer. Cloud sessions suit long-running tasks such as large refactors, test suites, and migrations.